**A colleague's Claude Code link uses `prompt=` and mine uses `q=`. One of us must have it wrong, right?**

Neither of you does. In the Claude Desktop deep link `claude://code/new`, which opens Claude Code in the desktop app, `q` holds the text to prefill in the composer, and `prompt` is accepted as an alias for it. These two links therefore prefill the same text:

```
claude://code/new?q=Fix%20the%20failing%20test
claude://code/new?prompt=Fix%20the%20failing%20test
```

The parameter is optional, so `claude://code/new` is also valid alone. The value must be URL-encoded, and text in `q` is truncated to roughly 14,000 characters. The alias is specified for the Claude Code link, so use `q` in new chat and Cowork links.